# Troubleshooting workspaces on Claude Platform on AWS

**My inference request doesn't say which workspace it is for.**
Inference and resource requests on Claude Platform on AWS target a workspace, so pass its ID in the `anthropic-workspace-id` header. The value starts with `wrkspc_` and continues with an alphanumeric identifier, as in `wrkspc_01AbCdEf23GhIj`.

**The ID is right, but I can't reach the workspace.**
Compare the region of the endpoint that you are calling with the workspace's region. A workspace belongs to one AWS region, fixed by the endpoint that was called to create it. One created in `us-west-2` is accessible only through the `us-west-2` endpoint.

**I want to list workspaces, but I have no ID for the header yet.**
The Admin API workspace endpoints don't require `anthropic-workspace-id`. List and create operate on the organization. Get, update, and archive identify the workspace by an ID in the URL path.

**I need figures for a single region.**
Usage, quotas, cost, files, batches, and Skills roll up by workspace. Since each workspace has one region, the Claude Console provides per-region breakdowns.

**A request I just sent is missing from the Usage page.**
Data can take a few minutes to appear. The Claude Console **Usage** page reports tokens by model, workspace, and dimension.

**AWS Cost Explorer doesn't split my spend by model.**
Cost Explorer shows the aggregated Claude Consumption Unit (CCU) line item. For cost by model and workspace, open the **Cost** page in the Claude Console. Invoicing is managed by AWS Marketplace.